**Worked example: planning a company review with Financial Datasets**

An analyst wants to review the finances of a U.S. company using the Financial Datasets plugin for Claude. The steps below pair each of her questions with the tools whose names fit it.

*Step 1: check the scope.* The plugin's Claude marketplace listing claims structured, real-time stock market data for 27,000+ active and delisted U.S. tickers (trading symbols). By that description the coverage extends to delisted tickers, which is relevant if her company no longer trades.

*Step 2: read the core statements.* Three tools carry the names of the standard financial statements. For revenue and expenses she notes `get_income_statement`; for assets and liabilities, `get_balance_sheet`; for cash moving in and out, `get_cash_flow_statement`.

*Step 3: add detail and metrics.* Her question about segments of the business points to `get_segmented_financials`. Two separate tools have metrics in their names, `get_financial_metrics` and `get_financial_metrics_snapshot`, and she lists both.

*Step 4: turn to filings and earnings.* The plugin has `get_filings` and `get_filing_items` for filings, along with `get_earnings` for earnings.

*Step 5: look at KPIs.* A KPI is a key performance indicator. Three tools share the `get_kpi_` prefix: `get_kpi_metrics`, `get_kpi_guidance` and `get_kpi_non_gaap`. In finance, guidance is a company's own outlook for its results, and non-GAAP describes figures that depart from generally accepted accounting principles.

Her finished plan names twelve Financial Datasets tools. Six cover financial statements and metrics, and six cover filings, earnings and KPIs.